The stream-based agentic runtime is the first of three new technologies in the architecture Netomi rethought for ADX, its Agentic Digital Experience. According to Founder and CEO Puneet Mehta, the runtime keeps interpreting the scene, including what the customer is doing, which elements are on screen, and how they relate to one another. This lets it adapt content, offers and layout together as circumstances change. The other two technologies are the digital world model and primed reasoning.